Code that branches on the state of a spend limit increase request in the Claude API's beta organization API has three cases to handle: `"pending"`, `"approved"` and `"denied"`. The time span tied to the request likewise has three possible values, `"daily"`, `"weekly"` and `"monthly"`. The first set appears in the `status` field and the second in the `period` field of the `BetaSpendLimitIncreaseRequest` object.